**Troubleshooting: "I already pay for Claude, so why is the Claude API billed separately?"**

**Symptom.** You subscribe to a paid Claude plan and want to start using the Claude API. You expected the subscription to be the only thing you needed, but API usage turns out to have its own billing.

**Cause.** This is how the products are arranged, and it is not a billing error. Claude paid plans and the Claude Console, Anthropic's developer platform, are distinct products built for different purposes. Your subscription enhances chatting with Claude. The Claude API is billed apart from that subscription.

**Check which plan you have.** If you are on Claude Max, Ultra, or Team, your plan includes monthly credits for the Claude API. Those credits exist alongside the general rule that API usage is billed separately from paid Claude plans.

**Resolution.**

1. Decide whether you need enhanced chat features, API access, or both.
2. For enhanced chat features, keep your paid Claude plan, or sign up for one.
3. For API usage, set up access to the Claude Console. This is a separate step from subscribing.
4. If you want both, do steps 2 and 3 together, since each product covers a different need.

**Further reading.** The Claude Help Center article "How do I pay for my API usage?" explains Claude Console billing.